Claude Mobile needs a minimum app version to sign in to an account that uses two-step verification by text message, the setting that asks for a texted six-digit code at sign-in. Claude for iOS must be version 1.261023 or later, and Claude for Android must be version 1.261030 or later. A user who can't sign in to the app, or who sees "Update the app to sign in to this account," should update it and try again.